**Whole site versus just the docs host: how do I write each one?** Hello! I have two Claude web search setups. One should cover everything under `example.com`, and the other should see only our documentation subdomain.

For the whole site, list the parent domain. In the domain filters of the Claude API's web tools, `example.com` automatically includes subdomains such as `docs.example.com`. Skip `*.example.com`, which is invalid because wildcards aren't allowed in the domain.

For documentation only, name that subdomain:

```json
{
  "type": "web_search_20250305",
  "name": "web_search",
  "allowed_domains": ["docs.example.com"]
}
```

This version returns results from `docs.example.com` alone, with nothing from `example.com` or `api.example.com`.